A museum's web team got its first reply from Claude with a small Ruby script, and now it wants to build an audio-guide companion that answers visitors' questions. The lead developer isn't sure whether to read about advanced features or to start building screens.

The Claude Platform quickstart gives a clear order: once the first API call works, learn the Messages API patterns next, because every Claude integration uses them. The script already calls the Messages API through the Ruby SDK:

```ruby
require "anthropic"

client = Anthropic::Client.new

message = client.messages.create(
  model: Anthropic::Model::CLAUDE_OPUS_5_6,
  max_tokens: 1000,
  messages: [
    { role: "user", content: "Who painted in the Impressionist style?" }
  ]
)
```

The guide to read is "Using the Messages API", which teaches multi-turn conversations, system prompts, stop reasons and other core patterns. Model comparisons, the feature list, SDK references and authentication options come afterward, once the basics feel comfortable.